Two texts are waiting on a hotel group's guest-relations lead: a short note for the staff noticeboard and the welcome booklet placed in every room. Both need translating in the hotel's voice. She is content with machine output for the note, while she wants a person to verify the booklet.

The LILT plugin for Claude, found in the Claude marketplace, offers both routes. Its listing says users can submit content for "brand-aligned translation" through either "customized AI or human-verified translation," and that "a simple prompt" is all the submission takes. LILT claims this ensures the highest quality "while you maintain full control."

After adding LILT to Claude, she can write one prompt submitting the note for customized AI translation and another submitting the booklet for human-verified translation. The choice between the two routes stays with her for each piece of content.